# The `allowed-tools` field in Agent Skills

`allowed-tools` is an optional field in the YAML frontmatter of an Agent Skills `SKILL.md` file. It holds a space-separated string of tools that are pre-approved to run. The field is experimental, and support for it may vary between agent implementations.

```yaml
allowed-tools: Bash(git:*) Bash(jq:*) Read
```

The example lists three entries, `Bash(git:*)`, `Bash(jq:*)` and `Read`, with a single space between each.